`UpdateSession` collects the writes to an existing session's events, resources and threads on Claude Platform on AWS, plus updates to the session itself. Two examples of routes this IAM action authorizes:

```text
POST /v1/sessions/{id}/events
POST /v1/sessions/{id}/threads/{id}/archive
```

The first sends an event and the second archives a thread. Adding, changing and deleting session resources map to the same action. None of these writes is blocked by a deny on `aws-external-anthropic:Create*`, `Delete*` or `Archive*`.